The `testdino-audit` skill in the TestDino plugin defines a preferred flow of five steps for a TestDino audit of Playwright test code:

1. Call `health` if `projectId` is not known.
2. Fetch the audit context, which is a read-only step.
3. Review the local Playwright target and write findings to a local markdown file.
4. Submit the completed report.
5. Browse or retrieve previously submitted audits.

The calls in this flow go to tools on the TestDino MCP server.